**`search-actors` and `fetch-actor-details` in the Apify plugin**

`search-actors`, `search-actors-widget`, `fetch-actor-details` and `fetch-actor-details-widget` are four of the tools in the Apify plugin for Claude. They serve to find Actors and to get their details, where an Actor is one of the web scraping, crawling, data extraction or web automation tools in Apify's marketplace. The names come in two pairs: each base name also appears in a form ending in `-widget`.